**Fallback models and capabilities**

Fallback models in the beta Swift package `ClaudeForFoundationModels` are the models, set with `fallbacks:` on `ClaudeLanguageModel`, that retry a declined request. Each one gets the thinking and effort it accepts, the same way the requested model does. With `fixedEffort:`, which pins an effort level, each fallback gets the closest level it accepts. A fallback can also narrow what the model offers. A schema or an image needs every model in the chain to support it, and sampling parameters are sent only when every model accepts them.